The developer of a travel-itinerary planner expects the reasoning area of her TypeScript app to fill steadily while the model works. Instead it sits empty for a while and then the summary shows up. She suspects a buffering bug in her own loop.

This timing is how the Claude API behaves on Claude Opus 5.6 and Claude Sonnet 5.6. With summarized thinking, requested through `display: "summarized"`, a summary is delivered only once its thinking block (the content block that holds the reasoning) has finished. A placeholder printed at `content_block_start` can cover the wait:

```typescript
const stream = client.messages.stream({
  model: "claude-opus-5-6",
  max_tokens: 64000,
  thinking: { type: "adaptive", display: "summarized" },
  messages: [{ role: "user", content: "Plan three days in Lisbon" }],
});

for await (const event of stream) {
  if (event.type === "content_block_start" && event.content_block.type === "thinking") {
    console.log("\n[Thinking...]");
  }
  if (event.type === "content_block_delta" && event.delta.type === "thinking_delta") {
    process.stdout.write(event.delta.thinking);
  }
}
```